The widget templates in the `build-mcp-app` skill, which ships in the `mcp-server-dev` plugin of anthropics/claude-plugins-official, are intentionally framework-free. Its picker, confirm dialog and progress widgets are plain HTML, CSS and JavaScript with no React or Vue. The skill's widget-templates reference gives its reasoning: widgets are small enough that the hydration cost of React or Vue usually isn't worth it.